An insurance-quote comparison tool has an admin dropdown for the consulting model, and it shows the same options whichever working model is selected. Some selections fail with a `400 invalid_request_error`.

The tool uses Claude's advisor tool, in beta on the Messages API, where an executor model does the task and consults an advisor model for guidance. Every executor has its own list of accepted advisors, so the dropdown must change with the executor. These list sizes help check each menu:

| Executor | Accepted advisors |
| --- | --- |
| Claude Fable 5.2, Mythos 5.2 | 2 |
| Claude Fable 5.1, Mythos 5.1 | 4 |
| Claude Fable 5, Mythos 5, Opus 5.6, Opus 5.5, Opus 5 | 9 |
| Claude Sonnet 5.6 | 10 |
| Claude Sonnet 5.5 | 11 |
| Claude Opus 4.8, Opus 4.7 | 13 |
| Claude Sonnet 5, Haiku 5.5 | 15 |
| Claude Opus 4.6 | 16 |
| Claude Sonnet 4.6 | 17 |